**After breaking out of a tool runner loop**

A `break` inside `for message in runner:` leaves an Anthropic Python SDK tool runner (from `client.beta.messages.tool_runner()`) unfinished rather than ended. From there the program has two options. To pick the run up again and get its final message, it calls `runner.until_done()`. To abandon the run for good and end the runner's OpenTelemetry span, it calls `runner.close()`, written as `await runner.close()` on the async runner.

```python
for message in runner:
    break

runner.close()
```